**Q: I'm worried about my token bill. If I give Claude several Skills, am I paying for all of their instructions and scripts on every call, even the ones it never touches?**

No. Claude Skills keep token usage low through progressive disclosure, meaning a Skill's content is loaded in stages instead of all at once. At the start, Claude sees just the metadata for each Skill, which is the name and description in the YAML frontmatter of its `SKILL.md` file. The full contents, including any helper scripts and resources, are loaded only when that Skill is relevant.

You pay for what you use: an unused Skill costs only its metadata. A Skill that Claude does use is not free, because its full instructions (under 5k tokens) get loaded at that point.